**`issuer_id` and `target`: how a federation rule refers to other objects**

`issuer_id` and `target` are the arguments of `client.beta.organization.federation.rules.create()` that point at objects created earlier through the Claude Admin API. `issuer_id` receives the `id` of a federation issuer. `target` names a service account by its `id`. Each of these service account and federation calls needs an `org:admin` OAuth token. In the Python lines below, `issuer` is the result of `federation.issuers.create`.

```python
sa = client.beta.organization.service_accounts.create(name="inference-worker", organization_role="developer")

# arguments to federation.rules.create:
#   issuer_id=issuer.id
#   target={"type": "service_account", "service_account_id": sa.id}
```